An invoicing startup reused an existing URL builder for its new Claude account login button. The generated request carries several connection-related fields, and the developer can't work out what to fill in for a plain login.

Those fields don't belong in the request. An authorization request for signing in with Claude (in beta) should omit three parameters, since sign-in makes no use of them:

- `connection_type`
- `connection_auth_target`
- `user_profile_id`

The developer removes them whether the parameters travel in the query string of a standard request or in the body of a pushed authorization request.

Dropping `connection_type` also affects what the customer sees. A request that has only sign-in scopes, such as `openid email`, and no `connection_type` needs no organization, so the approval page doesn't ask the person to pick one.